The invoice-chase skill belongs to Claude's Small Business plugin, offered on Pro, Max, Ultra, Team and Enterprise plans. It ranks overdue invoices and drafts a reminder for each one, matching every reminder to how that customer has paid before. By default it works with Airwallex, Gmail, Intuit QuickBooks, Microsoft 365, MYOB, NetSuite, Notion, PayPal, Shopify, Square, Stripe, Xero and Zoho Books. The owner sees the drafts before anything sends.